**I just started with Claude Code and my repo has a CLAUDE.md. Do I have to tell Claude to read it each time?**

No. `CLAUDE.md` is a plain markdown file, and Claude Code reads it automatically at the start of every session in that directory. You don't need to mention it in your prompts or attach it by hand. If the file exists, Claude has already read it.

Think of it as the briefing you would give a capable new teammate on their first morning. It explains how the team does things, what to avoid, and where the important pieces of the project live.